A firmware-auditing startup posts an Anthropic Verification Portal link in a chat channel shared with several clients, tagging a junior analyst at one of them. The analyst logs in and sees **Admin access needed**.

There are two mistakes. First, an enrollment link, which connects a Claude API user profile to an end customer's Anthropic organization, works for whoever holds it until it expires. It belongs only with the end customer it was created for, not in a shared channel.

Second, linking a user profile is limited to an admin or owner of the end customer's Anthropic organization. Someone without that role gets the **Admin access needed** message and cannot complete the link. If the analyst is an admin or owner in another organization, they can switch to it. Otherwise the startup should tell the client that an admin or owner has to open the link.